Anthropic's "Building AI agents for startups" describes the stage at which a startup is ready to pursue larger challenges with AI agents. By then, agents are handling real work across different parts of the business. Core capabilities have been built and refined, and multiple people use them regularly, which proves that agents can deliver meaningful wins. The technical team has also gained real experience and practical lessons from getting agents up and running.